A private equity team that wants to source new deals, prospect companies in a sector, or contact founders needs to find candidates, learn whether the firm already knows them, and write a first email. Anthropic packages that work as a skill named deal-sourcing. It sits in the private-equity vertical plugin of the anthropics/financial-services repository on GitHub and covers target discovery, a CRM check for existing relationships, and personalized founder outreach drafts.